A team is drawing the status screen for a survey-analysis tool whose customers pay for their own Claude usage. The mock-up has three tiles: "Linked," "Budget remaining," and "Customer notified."

The tool uses Linked billing, the beta Claude Platform feature in which a customer approves an app and their Claude organization pays for the usage. Each tile falls on one of the app's three blind spots. Anthropic doesn't tell the developer when a customer unlinks, so "Linked" is only as fresh as the app's last check. The app can't see the customer's spend cap or how much of it is used, so "Budget remaining" has nothing behind it. Anthropic also doesn't guarantee that its emails are sent or delivered, so "Customer notified" can't rest on them. The team should decide what the product itself tells customers in each of the three cases.